**Decision guide: `auto` or `always_ask` for a tool in Claude Managed Agents**

Both permission policies can pause a tool call in a Claude Managed Agents session, but they make different promises. `always_ask` holds the tool's calls for your approval. `auto` lets the server evaluate each call and pick the outcome.

*Does a person have to look at the call before it executes?* Put `always_ask` on that tool. Its tool-use events show `"evaluation": {"type": "always_ask"}` together with `evaluated_permission: "ask"`, meaning that the call waits for approval. The `auto` policy is not a human checkpoint. When the server finds a call safe, the call runs before anyone has seen it, and what it does may be impossible to reverse.

*Is the server's judgment enough for this tool?* Then `auto` fits. A call that passes appears as `{"type": "auto", "evaluated_permission": {"type": "allow"}}` with a top-level `"allow"`, and for a prebuilt or MCP tool that is a report of something that has already run. Your client still needs an approval path, since a call on which the server reaches no determination can be paused: it arrives as `{"type": "auto", "evaluated_permission": {"type": "ask", "reason_code": "indeterminate"}}` with a top-level `"ask"`.

*Should every call simply go through?* The third policy is `always_allow`, whose events pair `{"type": "always_allow"}` with `"allow"` to show that the call ran.

Policies can be mixed within one toolset. This entry uses `auto` as the default and reserves `bash` for review by a person:

```json
{
  "type": "agent_toolset_20260401",
  "default_config": { "permission_policy": { "type": "auto" } },
  "configs": [
    { "name": "bash", "permission_policy": { "type": "always_ask" } },
    { "name": "web_fetch", "enabled": false },
    { "name": "web_search", "enabled": false }
  ]
}
```